Two Claude for commerce examples, travel and entertainment, deal with time-bound inventory, and both use fictional data. The travel storefront has date-bound inventory and an itinerary component, while its merchant portal has an occupancy calendar and date-window rate moves. The entertainment storefront has timed holds, waitlists, transfers, and a venue map, while its merchant portal has event pacing and hold releases that add real capacity. Claude for commerce is an open-source blueprint for shopping and merchant agents on Claude.